**Tasks that still required curl on Aug 26, 2026**

Retrieving a usage or cost report from Anthropic still called for curl as of Aug 26, 2026. The same held for the Claude Enterprise endpoints for user management and for analytics. Anthropic stated this limit, qualified with the words "for now", in the changelog entry announcing beta support in the ant CLI and the Python, TypeScript, C#, Go, Java, PHP, and Ruby SDKs for the Admin API.